The doubled baseline is the first thing run in a measured latency search, a staged method for comparing many latency changes to a Claude API workload on an eval. It takes the current setup, unmodified, and runs it twice, side by side, over the same tasks. No candidate change is included in this run, so both sides are the setup already in use. Candidates are tried only after it has finished.